**Q: I already append my own `tool_addition` and `tool_removal` blocks. Can I also call `runner.remove_tools()` on those same tools for convenience?**

Pick one approach per tool. In the Anthropic Python SDK tool runner (`client.beta.messages.tool_runner()`), there are two ways to change a tool during a run: the runner's `add_tools()` and `remove_tools()` methods, or `tool_addition` and `tool_removal` blocks that you append yourself. A given tool should be managed by one of them, never both. If you add a tool with a block you wrote, don't use the runner methods on it, and the reverse holds as well. The runner methods rely on the `inline-tools-2026-09-15` beta, which you pass in `betas` because the runner doesn't add it.